**What exactly makes a self-hosted worker let go of a session?**

Three things, in Claude Managed Agents (beta):

1. The session ends.
2. You stop the session's work item, which is the queue entry the worker claimed for that session.
3. The session sits idle until it reaches the worker's idle limit.

The third case leaves the session open. Suppose a user goes to lunch mid-conversation and the worker finishes with the quiet session. When the user returns and you send a new event, such as their next message, a worker claims the session again. It may be the worker from before or a different one, and whichever claims it downloads the session's memory stores again.